"Is this answer good?" is the only instruction a support operations lead gives the second model that checks Claude's one-sentence ticket summaries. He has never written down what good means, and he can't explain to his team why one summary passes and another fails.

That second model is an LLM judge, a grader in an eval, and it needs a rubric. A rubric is a written set of rules for what counts as correct and what counts as incorrect, and it should be detailed and clear. Think of an exam: the essay question goes to a teaching assistant, and the assistant gets a grading guide. He should write the rules for both sides and put them in the judge's prompt. In Claude Academy's Meridian example eval, for instance, the rubric says that turning an explicitly reassuring routine note into a top risk is incorrect.